**Eliciting input when server-to-client requests are not allowed**

An MCP server connected under the 2026-07-28 revision may not send requests to the client. A tool that needs an elicitation answered has to use multi-round tool results (MRTR), returning `input_required` so that the client responds and repeats the `tools/call`. Code written the legacy way fails with an error on such a connection. The legacy call in question is `server.elicitInput`, which appears in the MCP Inspector's test servers as the preset named `collect_elicitation`.